From his office laptop, a game studio's tools programmer can push files to the asset store easily. He wants to know whether the store also accepts a file arriving from the outside.

His MCP server takes Claude connector uploads through the experimental `io.modelcontextprotocol/files` extension. After a test first call returns an upload target (the URL, method and headers for sending the file), he sends the file from a machine outside his network, replacing `FILE` and `URL` and using the target's method and headers:

```bash
curl --http1.1 --ipv4 --request PUT --data-binary @FILE \
  --header 'Content-Type: application/pdf' --header 'Expect:' --max-time 80 \
  --output /dev/null --write-out '%{http_code}\n' 'URL'
```

The command prints the storage's status, such as `200`. Two adjustments may be needed. If the target lists no `Content-Type`, he writes `--header 'Content-Type:'` so that curl doesn't add its own. For a file over 200 MiB, he raises `--max-time` to 30 plus one second for each 4 MiB, which is 105 for a 300 MiB file.